Each month a birdwatching app summarizes sighting reports that clubs post online. One morning its requests fail with `organization_media_urls_disabled`, because an organization admin turned off PDFs by URL in the Claude Console. The developer assumes he must now save every report to disk before sending it.

Base64, which places the encoded PDF inside the Claude Messages API request, is one alternative, and it needs no local file. Python can download the bytes and encode them directly:

```python
import base64
import httpx2

pdf_data = base64.standard_b64encode(
    httpx2.get(pdf_url, follow_redirects=True).content
).decode("utf-8")
```

When a report does live on disk, only the origin of the bytes changes:

```python
with open("document.pdf", "rb") as f:
    pdf_data = base64.standard_b64encode(f.read()).decode("utf-8")
```

Both versions feed the same content block: `{"type": "document", "source": {"type": "base64", "media_type": "application/pdf", "data": pdf_data}}`.